# Decision guide: will Claude Tag act in a channel shared with an unpaired workspace?

This guide covers a Slack Enterprise Grid channel shared between a workspace paired to your Claude organization and an unpaired workspace, meaning one not paired to any Claude organization. Work through the questions in order.

**1. Can Claude reply in the channel at all?** It can if the app is installed for the entire Slack organization and the enable switch at the top of the **General** tab on your organization's **Slack** page is on. Claude then works with the **Slack** page's access and settings, and the work bills to your organization.

**2. Is guest access at its default, Restrict?** If so, the guest check runs before anything else and can refuse the reply. One example is when the app hasn't been added to the unpaired workspace.

**3. Who sent the request, and is another Claude organization paired in the Grid?** Claude checks which workspaces the sender belongs to. A person's home workspace is the one Slack lists as the workspace on their account.

| Sender | No other Claude organization paired in the Grid | Another Claude organization paired in the Grid |
| :- | :- | :- |
| Member of your paired workspaces | Claude acts | Can get a refusal; Claude doesn't act if the home workspace is paired to the other organization |
| Belongs only to unpaired workspaces | Claude acts if the app has been added to their workspace and Slack reports a home workspace for them | Claude doesn't act |

A sender Claude doesn't act for can get a notice only they can see. When a second Claude organization is paired in your Grid, have your own members use a channel that belongs to a single workspace.